The initiating-coverage skill's income statement template, in Task 2 of that skill in Anthropic's financial-services repository, includes ratio rows alongside its amounts. They cover year-over-year (YoY) revenue growth %, gross margin %, EBITDA margin %, EBIT margin %, tax rate % and net margin %. At the bottom, the template reports both basic and diluted shares, in millions, and both basic and diluted earnings per share (EPS).